A computer science student, Wei, clones a classmate's repository and runs `claude agents` inside it. A prompt appears asking about trusting the workspace. He had seen that question when starting `claude` in new folders, but never from this command, and he wonders if something is misconfigured.

Nothing is wrong. Claude Code 2.1.225, released on August 8, 2026, added a workspace trust prompt to `claude agents` for untrusted directories. The change made the command match what `claude` already did in the same situation.

```
claude agents
```

On 2.1.225 or later, running that command in an untrusted directory brings up the prompt. Wei should treat it as he treats the one from `claude` and decide whether he trusts the cloned folder before he continues.